**No usage logs, only request timestamps. Can I estimate a Claude prompt cache hit rate from that?**

Yes, by simulating the TTL walk. The TTL (time to live) is how long a cache entry lasts. Sort the timestamps, then count a hit each time the gap to the previous request is less than or equal to the TTL. In Python:

```python
def count_hits(timestamps, ttl_seconds):
    ts = sorted(timestamps)  # seconds
    return sum(1 for prev, cur in zip(ts, ts[1:])
               if cur - prev <= ttl_seconds)
```

You compare against the previous request, and not against the moment the entry was first written, because a cache read refreshes the entry. Divide the hits by the number of requests for the estimated rate.